During code review, Amara notices that a colleague has placed two values from their Zoom OAuth app into the front-end code of a scheduling site. She wants to know whether either value can stay in the browser.

The Marketplace reference of the Zoom plugin, a partner-built Claude plugin in Anthropic's knowledge-work-plugins repository, says that Zoom OAuth apps have two credentials with different handling:

- **Client ID** is a public identifier.
- **Client Secret** must be kept secret and used server-side only.

The Client ID being visible is consistent with its public role. The Client Secret in front-end code breaks the server-side-only rule, so Amara asks her colleague to move it to the back end. Both values are found under the **App Credentials** section of the app's configuration in the Zoom App Marketplace.